**Q: I've got a mention group set up in a Zoom chat channel and now need to change who's in it. Which endpoint deals with its members?**

Use the `members` path under the mention group. The Team Chat reference in the partner-built Zoom plugin for Claude (anthropics/knowledge-work-plugins) lists one Zoom Team Chat API path for this, with three methods:

```
/chat/channels/{channelId}/mention_group/{mentionGroupId}/members
```

GET lists the members of the mention group, under the operation ID `listTheMembersOfMentionGroup`. POST adds channel members to the group (`addAChannelMembersToMentionGroup`). DELETE removes members from it (`removeChannelMentionGroupMembers`). The path takes both the channel's ID and the mention group's ID, and the `/members` ending matters, because DELETE on the path without it deletes the mention group itself (`deleteAChannelMentionGroup`).